**Setup tokens**, on a tunnel's page in claude.ai, is where an Owner revokes the setup token of a Claude Enterprise MCP tunnel. With the Setup token option, the stack's setup component uses that token to add its certificate authority (CA) through the tunnel certificate API, which is in beta. Ask for revocation as soon as setup passes. A running install has no need of the token, and its holder can add or revoke a CA on the tunnel until it is revoked or expires.